When the help menu is open in Claude Code, or a permission prompt is on screen, the custom bar at the bottom of the interface goes away for a while. This is expected behavior, and the disappearance is temporary. The bar in question is the status line, the script-driven row set up with `/statusline` or the `statusLine` setting, which Claude Code hides during certain UI interactions.